**Design review questions for a commerce agent**

Each question below comes with the answer given in Anthropic's "A guide to the anatomy of effective commerce agents" (September 2, 2026).

*Where do skills enter the context?* Skills, the procedures the agent loads when needed, should arrive as tool results and should not be appended to the system prompt. That way the skill body is cached along with the conversation prefix.

*Do cache breakpoints move?* The newest one should advance to the end of each user turn, because a request allows only a limited number. Accumulated history, long search responses included, is then read from cache in each round.

*Was the model comparison fair?* One prompt run across several models may understate those it was not written for. The authors say smaller models usually need instructions spelled out that the current model infers, and larger ones follow literally what a smaller one ignored. Iterate a few rounds on each candidate's failing cases before excluding it. Check p90 and p99 latency too, where a more intelligent configuration sometimes wins through better tool-call planning and fewer rounds on the most complex requests.

*Where does long-term memory live?* It belongs in the company's systems rather than the model. A flat markdown profile suits small profiles read only by the agent. Most production agents outgrow it and move to the database already in operation, which remains queryable, allows deterministic behavior on specific attributes and joins to existing user data.

*Is memory handled as personal data?* The facts are often regulated, under rules that vary by jurisdiction. Look for a validator on the write path that enforces permitted memory types, user access to view, correct and delete facts (tied to account-deletion and data-request flows), a retention period, and a per-deployment switch for regions that cannot take on these obligations.